The Senior Digital Skills Class plugin, which Lex from SigmaStudioz made for planning, funding, running and measuring a hands-on digital-skills class for older adults, comes with four things besides its teaching topics. Its Claude marketplace listing gives them as learner-safety boundaries, "honest funding leads", a cost sheet and pre/post outcomes. The word "honest" is the listing's own description of the funding leads.